**Monitoring Claude Managed Agents sessions with webhooks**

Claude Managed Agents is a beta feature, enabled with the beta header `managed-agents-2026-04-01`. The beta is offered on the Claude API, Amazon Bedrock, Claude Platform on AWS, and Claude Models on Google Cloud (Anthropic managed).

An operator who runs agent sessions needs to know when one of them calls for attention. Webhooks carry that signal, and each kind of trouble has its own:

| Situation | Webhook |
| --- | --- |
| A session goes idle, whatever the cause | `session.status_idled` |
| A session reaches a budget | `session.budget_reached` |
| A session terminates | `session.status_terminated` |
| A scheduled run fails to start a session | `deployment_run.failed`, `deployment.paused` |
| An MCP OAuth credential cannot refresh | `vault_credential.refresh_failed` |

The first row is the broadest. Waiting for approval is one reason a session goes idle, but `session.status_idled` fires on every transition to idle, so receiving it does not tell you that an approval is pending. Its name is also easy to confuse with a neighbor: the webhook ends in `idled`, while the matching entry in the session's own events is called `session.status_idle`.

Two practices go with any subscription. Check the signature on every delivery that arrives. Also plan for deliveries that never reach you, because a webhook can be missed. A scheduled job that lists your sessions and inspects the idle ones covers that gap.